To keep his repository tidy, a backend developer named Arjun plans to put linting, deployment and the new security scan into one workflow file.

The Claude Security GitHub Action's rules say to keep unrelated steps and jobs in another workflow. There are two reasons: the action changes the runner, and it trusts earlier runs of its own workflow. Arjun should leave the scan in a file of its own, such as `.github/workflows/claude-security.yml`, and move linting and deployment elsewhere.

The same rule covers how the code is checked out. Every `actions/checkout` step should be given this setting:

```yaml
        with:
          persist-credentials: false
```

The word "every" applies literally. If Arjun uses two jobs, one for the review and one for suggested fixes, each checkout step in them needs the setting.